The tres-recon-gaps skill, which belongs to the TRES Finance plugin for Claude Code, shows an amber warning badge on any reconciliation gap row where `pendingTransactionsCount > 0`. The badge signals that the row has pending transactions, and those transactions may reduce the gap once they are confirmed.